The throttle in a property-management app that drafts tenant notices switches itself off whenever a lookup of its Claude workspace's caps comes back empty for a model. That logic misreads the Rate Limits API. By default, `/v1/organizations/workspaces/{workspace_id}/rate_limits` lists only overrides, the values set on the workspace itself, and silence means inheritance.

Two kinds of gap can occur. When a whole rate limit group (models or a resource sharing one set of limits) is absent from `data`, the workspace has no override there and the organization-level limits apply; the workspace is not unlimited. When the group is present but one limiter type, such as `output_tokens_per_minute`, is absent from its `limits[]`, the organization's value applies to that limiter. The throttle should fall back to the figures from `/v1/organizations/rate_limits`, or pass `include_inherited=true`. Both endpoints require Admin API credentials.